# Runbook: Picking Up a Claude Eval Hill-Climb After the Session Died

Use this runbook when a hill-climbing loop on a Claude-powered app (repeated rounds of running a fixed eval, changing the app and rerunning) was interrupted and a fresh session must continue it.

1. **Reload the position.** Read `_state.json` and the per-round `vN/` directories in the flow directory, where the loop keeps its records. Exact resumption works only when state was written after every round and not saved for the end. If the proposer/analyzer, the part that reads traces and suggests changes, ran as its own long-lived session, look there too for the traces and scores it received and its rationale for each change, and rebuild it from them.

2. **Confirm the ground has not moved.** The runner and its dependencies should be pinned for the whole loop. A change in environment reuse, batching or defaults on the serving platform or harness makes new rounds incomparable with old ones. Check any semantics you depend on, such as one environment per case, in run artifacts; do not assume them.

3. **Recount the money, if cost is a guardrail.** Sum spend again from the `results.jsonl` files and add the billed usage of failed attempts recorded in `errors.jsonl`. Compare the total with the agreed ceiling, now and in every later round. Ask for approval before exceeding it. If the test score is clearly still climbing at the limit, offer to continue instead of stopping cold.

4. **Look for a stall before choosing the next change.** If the restored history shows a feature flat for three rounds, do not add more content for it yet. First find out whether the failure belongs to the grader, to the harness, or to something structural.